**What's the second step in Anthropic's enterprise AI guide for life sciences companies? I've heard it's about pilots.**

That's right. Step 2 of Anthropic's "Enterprise AI Transformation Guide for Life Sciences" is titled "Launch a pilot." Its central claim is that good pilots do two things at once: they deliver quick wins and they build capability in the organization. The guide gives three instructions for running them. Choose the projects carefully, show cross-functional potential, and learn rigorously from every experiment. The rest of the step follows that outline, covering project selection, knowledge-sharing between teams, success metrics agreed on before launch, and post-mortems once a pilot concludes.